# OpenTelemetry monitoring for Claude Cowork: purpose and availability

Claude Cowork can report its activity through OpenTelemetry (OTel). The output is a real-time stream of structured events that security and operations teams route into the SIEM and observability tools they already run. The stream suits four kinds of work: security monitoring and incident investigation, tracking tool and file access patterns across an organization, cost and performance analysis, and building dashboards and alerts in an existing pipeline.

## Plans and versions

OTel monitoring for Cowork is available on Team and Enterprise plans. It covers two kinds of session, and each has its own minimum app version:

- Sessions that run in the cloud, on desktop, web, and mobile, require Claude Desktop version 1.22209.3 or later.
- Local desktop sessions require Claude Desktop version 1.1.4173 or later.

## The unified chat and Cowork experience

A new Claude experience combines chat and Cowork. It is rolling out to Pro, Max, and Ultra plans. On Team and Enterprise plans, it is available where **Chat and Cowork unified** is turned on. An organization that has left the setting off keeps chat and Cowork as separate options, and OTel monitoring for Cowork still applies there.

## Export is opt-in

Being on an eligible plan does not start the stream. No data flows by default. Cowork exports events only after an admin configures an OTLP endpoint, which is the URL of the organization's OpenTelemetry collector.